**The `docker` group and session files**

The `docker` group on a Docker host has read access to session files when self-hosted Claude Managed Agents runs on Docker Compose. Each session's `/workspace` files, clones of private repositories among them, are readable by every member of that group. The files live in a volume on the host until the stack removes the volume, and no volumes are removed while the stack is stopped.